Removing a user device from a Zoom Room through the Zoom API has exactly one listed granular OAuth scope, `zoom_rooms:delete:device:admin`, with no `:master` counterpart. Changing the app version is different: it uses `zoom_rooms:update:device_app_version:admin` or `zoom_rooms:update:device_app_version:master`. According to the Zoom plugin's `granular-scopes.md` reference, these are the endpoints "Delete a Zoom Room user device" and "Change Zoom Rooms app version", filed under Zoom Rooms Devices.